Every Monday a recruiter asks Claude to draft replies to candidates in Outlook, and he wants to stop clicking the same confirmation for each draft. He works in Claude Desktop 20.12914.0 or later with the local Microsoft 365 connector, where the prompt for a write tool such as `outlook_create_reply_draft` offers two longer approvals in a task or a chat:

* **Allow for this task** covers the tool for the rest of the current task.
* **Allow for all tasks** also covers later tasks. It extends to the runs of scheduled tasks in the Claude tab too, unless the administrator sets `mcpScheduledTaskApprovalLifetimeDays`.

For weekly work, **Allow for all tasks** fits, though afterward an email that Claude reads could lead it to use the tool unasked. The eight send tools (such as `outlook_send_mail`), `outlook_delete_event`, `outlook_respond_to_event`, and `outlook_set_vacation` get neither option.